**Q: Anthropic's Claude campus program is only for undergrads, isn't it? I'm past that stage, so I figured there was nothing for me.**

No, undergraduates are one of three groups it serves. Anthropic's Claude campus program has a separate track for each level of study:

- Undergraduates apply to lead a Claude Builder Club, a campus club for AI builders.
- Master's students in STEM or the humanities apply to lead Claude Campus Conversations, which centers on discussion groups and events about AI and society.
- PhD students and postdoctoral researchers apply to lead Claude Science workshops for fellow researchers.

Students anywhere can apply, although the Grad and PhD programs may select from a smaller pool of schools during the initial pilot period. The program is closed for Fall 2026.